**Further tools of the Millentic connector**

The Millentic connector, listed in the Claude marketplace for querying business data and building dashboards, automations and internal apps, offers tools beyond those whose names start with `create_` or `delete_`. Nine such tools appear in its tool list:

```
construct_query
analyze_query_performance
compare_model_to_query
apply_source_replacement
configure_form_access
configure_interface_access
close_form
add_interface_asset
add_resources_to_workspace
```